**Q: I'm hand-writing HTTP calls to Claude Models on Google Cloud (Google managed). Does streaming go to the same URL as a normal request?**

No, the end of the URL changes. Requests to this offering are sent to an endpoint on Google Cloud's Agent Platform, and the suffix depends on the kind of request:

- An ordinary, non-streaming request goes to a URL ending in `:rawPredict`.
- A streaming request goes to a URL ending in `:streamRawPredict`.

If your code assembles the URL itself, choose the suffix according to whether the call streams. That same URL also names the Claude model, which is why a cURL request body for this offering omits `model`.